**Q: A coworker told me to write "think hard" in my Claude Code prompts to trigger extra reasoning. Is that a real switch?**

It isn't. Claude Code passes "think", "think hard", and "think more" through as ordinary prompt text and doesn't recognize them as keywords.

The keyword it does recognize is `ultrathink`. Put it anywhere in a prompt to request deeper reasoning on that one turn. Claude Code spots the word and adds an in-context instruction, and your session's effort setting, which controls how much Claude reasons in general, stays unchanged.

```
ultrathink about why this test fails only on the second run
```

Since the request covers a single turn, include the word again in any later prompt that needs it.